**Fetching new plugins and versions from Claude Code marketplaces**

New plugins and new plugin versions in a marketplace are fetched when Claude Code refreshes that marketplace from where it was added. From your shell, you can refresh all of your marketplaces or a single one:

```bash
claude plugin marketplace update
claude plugin marketplace update your-marketplace
```

The first form reports a count, for example `Successfully updated 2 marketplaces`, while the second reports `Successfully updated marketplace: your-marketplace`. The leading `Successfully` appears when stdout or stderr isn't a terminal. Both are forms of `claude plugin marketplace update`, whose name argument is optional.